An engineer who has to create and manage API keys in a Claude Console organization needs the `developer` role. A finance colleague who handles billing fits `billing`, a teammate who works in Claude Code fits `claude_code_user`, and someone who only tries prompts in the Playground needs just `user`. The Playground comes with all four. When one person must do all of this and also manage users, the fifth Console organization role, `admin`, is the one to assign. These role names don't describe Claude Enterprise organizations, whose roles differ.